After an administrator at a brewery group changed how long company conversations with Claude are kept, the developer of an internal knowledge-archive tool wants to know which records the change touches. The tool pulls its data through the Compliance API.

The setting is in claude.ai, on the Data and privacy page under **Organization settings** (https://claude.ai/admin-settings/data-privacy-controls). It reaches two kinds of data.

First, chat, file, and project content from claude.ai follows this organization retention policy, unless a user deletes the content sooner.

Second, local session transcripts, which come from sessions on users' machines in apps such as Cowork and Claude Code, are stored for 6 years by default. When the organization sets a finite custom conversation retention period in that same setting, they are stored for that period instead.

The developer schedules archive runs with both effects in mind, allowing for early deletion by users.